**How to print agent output from a Managed Agents session with the PHP SDK**

This procedure displays what a Claude Managed Agents session (beta) says and does, given an existing `$client` and `$session`.

1. Create `new GuzzleHttp\Client(['stream' => true])` and hand it to `streamStream()` under the `transporter` key of `requestOptions`.
2. Send the user's message after the stream is open.
3. Loop over the stream with `foreach` and branch on `$event->type`.
4. Call `$stream->close()` when the loop exits.

Three event types supply the display. The agent's output comes in `agent.message` events, where `$event->content` is an array of blocks; check that `$block->type === 'text'` before reading `$block->text`. When the agent calls a tool, the `agent.tool_use` event gives the tool's name in `$event->name`. For `session.error`, read the message with the null-safe operator and a fallback: `$event->error?->message ?? 'unknown'`.

```php
$streamingClient = new GuzzleHttp\Client(['stream' => true]);
$stream = $client->beta->sessions->events->streamStream(
    $session->id,
    requestOptions: ['transporter' => $streamingClient],
);
$client->beta->sessions->events->send(
    $session->id,
    events: [['type' => 'user.message', 'content' => [['type' => 'text', 'text' => 'Summarize the repo README']]]],
);

foreach ($stream as $event) {
    match ($event->type) {
        'agent.message' => array_walk(
            $event->content,
            static fn($block) => $block->type === 'text' ? print($block->text) : null,
        ),
        'agent.tool_use' => print("\n[Using tool: {$event->name}]\n"),
        'session.error' => printf("\n[Error: %s]", $event->error?->message ?? 'unknown'),
        default => null,
    };
    // answer paused tool calls and test exit conditions here
}
$stream->close();
```

The `default => null` arm lets every other event type pass through the `match` untouched. A complete loop also confirms paused tool calls and breaks when the session finishes, at the spot marked by the comment.